A typical project-level CLAUDE.md file, as Anthropic describes it in "How to scale agentic coding across your engineering organization," might cover four areas: development environment requirements, testing and code standards, key architectural patterns, and current focus areas. Anthropic calls the result "living documentation" that keeps Claude Code, its agentic coding tool, aligned with the team's practices as they evolve.